The classic Zoom OAuth scope `phone:read:admin` is where account-wide Zoom Phone communication data APIs are listed. The Classic OAuth Scopes reference in the partner-built Zoom plugin, part of Anthropic's knowledge-work-plugins repository, puts Get account's call logs, Get account's call history, List call logs, Get call recordings, Get recording by call ID, Get account voicemails, Get account's SMS sessions and Get account's fax logs under it. None of these eight appears under `phone:read`.